**Saw a 500 from Claude in my logs, and the PHP client never tried again. Isn't that supposed to be automatic?**

Usually it is, since the Anthropic PHP SDK retries 5xx server errors by default. Look at the response headers, though. When a response carries `x-should-retry`, whose value is `true` or `false`, the SDK obeys that header instead of the status code. A 500 sent with `x-should-retry: false` therefore gets no further attempt. Also confirm that `maxRetries` isn't set to 0 in your request options.

The pause before a retry is a separate decision. If the response has a `retry-after` header, the SDK waits for as long as it says. Without one, the SDK falls back to a short exponential backoff, meaning a delay that grows between attempts.